# Code review: a Python helper for approving connector requests

The helper below calls Approve Connector Request in the Claude Admin API, part of the beta Connectors API for Claude Enterprise organizations (not Claude Console organizations or those with HIPAA readiness enabled). `session` is a `requests` session that already carries the credential.

```python
def approve(session, base_url, req):
    r = session.post(
        f"{base_url}/v1/organizations/connector_requests/{req['connector_id']}/approve",
        headers={"anthropic-beta": "ce-connectors-2026-09-16"},
    )
    if r.status_code >= 400:
        return "failed, nothing changed"
    return r.json()
```

**Wrong ID in the path.** `connector_id` holds the organization's own Connector ID. The path parameter is `directory_connector_id`, the `mcpd_` ID of the listing in the connector directory. Use `req["directory_connector"]["id"]`, which is also the ID found on Connector Request Blocks.

**Misleading failure message.** "Nothing changed" is accurate for a `429`, which can come from the per-organization limit on approvals that enable a connector, a limit that applies beyond the Admin API's request limits. It is wrong for a `503`. The approval proceeds in steps that each stick, so the Connector may be enabled and members approved already. Repeat the call to finish. When `error.details.error_code` is `block_not_removed`, only the removal of the Connector Request Block is outstanding, and deleting the block directly also works.

**Missing branch.** A `400` with `connector_unavailable` means the organization has no Connector for the listing and claude.ai cannot enable it either. The caller needs to see this code so that it can deny the request and give the waiting members an answer.

**Undocumented credential.** Add a docstring saying that `session` must use an Admin API key with the `write:connector_requests` scope.